When a warehouse assistant looks up stock levels, its backend stores only the visible text and the tool call from each response, and discards whatever looks blank. The developer wonders whether that filter is safe now that the assistant runs on Claude Fable 5.2.

The filter should go. Adaptive thinking is always on for Claude Fable 5.2, so its Messages API responses can carry `thinking` blocks, and some of them are empty. The rule for these blocks is to pass them back unchanged on every turn, and it covers the empty ones too.

In a tool-use loop, where the model requests a tool, the application runs it and the result goes back, the `thinking` blocks travel in the same request as the tool results. For the warehouse assistant, that means keeping each response's blocks as received and resending them when it reports the stock count.